Companies come onto and drop off the list that Anthropic provides for checking which of your customers qualify for zero data retention (ZDR), so a saved copy can go stale. Run the opening request of the list's API download again and set its ID beside your stored one. If the two differ, fetch the new file and match your still-unmarked end customers against it. Each addition or removal by Anthropic produces a new version of the ZDR eligibility list.